**Q: My GitHub Actions workflow for publishing to the MCP Registry is committed, but nothing runs when I push to main. How do I kick it off?**

The example publishing workflow for the MCP Registry (currently in preview) runs on version tags, not on branch pushes. Its trigger in `.github/workflows/publish-mcp.yml` looks like this:

```yaml
on:
  push:
    tags: ["v*"] # Triggers on version tags like v1.0.0
```

To start a run, create a version tag and push it to the remote:

```bash
git tag v1.0.0
git push origin v1.0.0
```

Both commands matter. The first creates the tag, and the second pushes it, which is the event GitHub Actions responds to. Any tag matching the `v*` pattern, such as `v1.0.0`, starts the workflow.